**Q: Claude Code 2.1.337 fixed cloud sessions that kept sending refused requests at a usage limit. I assume that fix carried into 2.1.339?**

It didn't. Claude Code 2.1.339 reverted the 2.1.337 fix for repeated refused requests in cloud sessions at a usage limit. The changelog gives the reason: the fix could make Claude start again after you pressed Stop. Version 2.1.339 therefore doesn't include the 2.1.337 handling of those repeated refused requests, which was removed because of that side effect on the Stop action.